A user who keeps a general ledger in Rillet and wants Claude to search that enterprise resource planning (ERP) data, analyze it and act on it needs a connection between Claude and the ledger. The Claude marketplace lists a plugin that makes this connection. It is named Rillet, and its page is claude.com/marketplace/plugins/rillet.